**Could someone lay out the three Workspaces options on a Claude API telemetry destination? I can't tell which ones pick up future workspaces.**

You choose one when you add the OpenTelemetry destination, and it sets whose spans the destination receives.

- **All** covers every workspace in the organization, including the Default Workspace and any created later.
- **All except** behaves the same way but leaves out the workspaces that you pick.
- **Selected** covers only the workspaces that you pick.

So the first two pick up new workspaces and **Selected** doesn't. Coverage can overlap: the Claude API sends spans to every enabled destination that covers the workspace where the request or session runs.